The `self` entry in `subagents.predefined_agents` stands for the lead agent itself. In Claude Managed Agents (beta), a lead whose `multiagent_20261001` roster contains `{"type": "self"}` can spawn a copy of itself, for example to own one independent code change. The entry sits in the same list as specialist agent IDs and is shown to the lead under the lead's own name. Roster names must be unique, and no agent should be named `self`. A Python SDK fragment, using agents `reviewer` and `test_writer` created earlier:

```python
"subagents": {"type": "enabled",
              "predefined_agents": [reviewer.id, test_writer.id, {"type": "self"}],
              "inline_agents": {"type": "disabled"}}
```